The common agent patterns on Claude Platform include research (web search and code execution), coding (text editor and bash), cite-then-fetch (web search and web fetch), long-running agents (memory with any other tools), computer use and browser use. They rest on the fact that Anthropic-provided tools are designed to work together, typically with one tool that gathers or discovers and another that processes or acts. Each pattern is a starting point, not a prescription, and they can be mixed to suit the task.